**Does a failed token switch on Docker Compose take the tunnel down?**

Not by itself. Replacing a connect token for a Claude Enterprise MCP tunnel on Docker Compose briefly runs two tunnel clients, and the old one keeps serving if the second one fails. There is one catch: tunnel clients read their token at startup. If the old client restarts, it loads the stored token, and the first step of the switch already put the new token in place of the old one. The file it would read is `data/connect-token`.